**Q: I'm adapting the k12-teacher-skills repo. As I read it, social studies task text is pulled from shared content and never re-typed per tier. Have I got that right?**

Yes. In Anthropic's `k12-lesson-differentiation` skill, worksheet tasks are pulled one at a time, each followed by a workspace block:

```json
{"type": "from_shared", "key": "tN", "label": "N"}
```

Source-analysis task text is therefore identical on all three tiers. Writing space after each task is automatic, so no answer boxes are added.

A task may have at most one scaffold block directly above it, worded "For Task N — ...". These blocks appear on the Below tier only and follow the R4/R7 fade, in which scaffolds drop away as tasks progress. Tier-only add-ons, such as the Above "Go further" extension, get their own headed sections.